Input-hygiene levers reduce Claude API input spend by removing content from requests or deferring it. They target three things: reference material, tool schemas, and oversized media. To size them, a cost review finds the share of input spend going to whichever of these the levers would remove or defer. That share is the input-hygiene savings ceiling, an upper bound on what this group of levers can save.